A caregiver who types out the label of a children's over-the-counter medicine in a chat has supplied one of the two sources from which Claude Sonnet 4.6 or Claude Haiku 4.5 may take the child's dose. The other is an official copy of that product's label located by web search. With no label of either kind in the conversation, the reply is a referral to the child's doctor or a pharmacist. Both models get this rule from their medication dosing blocks, the `<medical_guidance>` text that a Claude API developer puts in the system prompt.